**Briefing: what to ask the mail administrator for a Kubernetes deployment of self-hosted Claude Managed Agents**

Before a self-hosted Claude Managed Agents server on Kubernetes can send risk detection alerts, three answers are needed from whoever runs the SMTP server.

**Does it offer STARTTLS?** This is mandatory, because the Managed Agents server connects only that way.

**Which port, and is the path direct?** The Managed Agents server must reach the SMTP server directly. It uses port 587 unless `mail.port` is set to something else, and `465` keeps it from starting.

**Who issued the certificate?** The Managed Agents server has to trust it. If the issuer is your organization's own certificate authority, get the certificate and check the Helm value `server.trustedCA.configMapName`.

- When the value is already set, add the certificate to the `ca.pem` in that ConfigMap. Other connections can use that ConfigMap, so extend it.
- When the value is empty, create a ConfigMap and set `server.trustedCA.configMapName` to `cma-trusted-ca`:

```bash
kubectl -n cma-server create configmap cma-trusted-ca --from-file=ca.pem
```

Restart the server in either case. A check that is running at that time fails.

Once the mail settings and any password are in place, the administrator's answers can be verified from inside the deployment. This command sends a test message to the address after `-to`, here a placeholder, and says whether the SMTP server accepted it:

```bash
kubectl -n cma-server exec deployment/cma-server -- /usr/local/bin/cma-server check-mail \
  -config /etc/cma-server/config.yaml -to user@example.com
```

If the values file contains `earlierNames: true`, the object and command names can differ from those shown.